**Using the Feature Development Plugin**

Anthropic's Feature Development Plugin can be used in two ways. The full 7-phase workflow is the one recommended for new features, and it starts with a command such as:

```bash
/feature-dev Add rate limiting to API endpoints
```

The plugin's agents can also be invoked manually with natural-language requests:

```
"Launch code-explorer to trace how authentication works"
"Launch code-architect to design the caching layer"
"Launch code-reviewer to check my recent changes"
```